The bucket is fine, the roles are fine, and still a ski-resort chatbot's workspace won't save. The message reads that Anthropic doesn't offer Human Review of data in your own storage.

This error concerns organization settings. Enterprise Frontier Safeguards (EFS, beta) needs Anthropic Human Review off, and two conditions must both hold for that:

* Anthropic has approved your organization to turn off Anthropic Human Review.
* Your organization's policy doesn't require Anthropic Human Review.

The failed save changed nothing, so the developer has nothing to undo. That holds equally for the other wording of the error, which says that Enterprise Frontier Safeguards needs Anthropic Human Review off.

To clear it, find the unmet condition. Missing approval calls for an Organization Admin to accept the terms, and a policy that requires review calls for an admin to change it.